A newly hired operations analyst at a machine shop finds that the shop's scheduling software has no ready-made link to Claude, and she wants to know her options before calling IT. The `custom-connector` skill in Anthropic's Claude for Manufacturing plugin (GitHub repository anthropics/claude-plugins-official) decides how to reach a plant's system with a seven-tier access ladder. Several rungs involve an MCP server, a connector through which Claude reaches a system. In order, the tiers are:

1. A vendor-native or hosted MCP that already exists
2. A community or third-party MCP
3. A documented API with a scoped custom MCP wrapper
4. A read-only database view or replica
5. A Zapier or iPaaS bridge
6. Screen-level automation (RPA)
7. A scheduled export contract

The skill has Claude work down this list in order and stop at the highest rung that works for her software.